**Q: I got a 403 back while approving a teammate's request for a higher spend limit with the Claude API. I looked for a `code` field at the top of the JSON and found nothing useful. Where is the specific error code supposed to be?**

It is nested. For the beta Approve Spend Limit Increase Request endpoint (`POST /v1/organizations/spend_limit_increase_requests/{spend_limit_increase_request_id}/approve`), an endpoint-specific code is the value of `error.details.error_code` in the response body. Open the `error` object, then its `details` object, and read `error_code` there.

The one code specific to this endpoint is `sandbox_egress_restricted`, which is paired with HTTP status 403. If your 403 is that error, `error.details.error_code` holds exactly that string.